Platforms that sell API access to a customer create that customer's user profile through the Claude API when onboarding them to Enterprise Frontier Safeguards (EFS), even if they use the Claude Console for other customers. The reason is a single profile field that the Console can't set. C# and Go name it `AccessType`, Java and PHP name it `accessType`, and its API name is `access_type`.